**Q: Why does S&P Global's Corp Dev tear sheet insist on peers next to the target's multiples, and what happens when the peer numbers don't come back?**

The Corporate Development (Corp Dev) reference in S&P Global's tear-sheet skill calls peer context "essential, not optional." Its argument is that a company's multiples in isolation tell a corp dev team nothing, because the team needs relative context to assess whether the target is cheap or rich versus the peer set. It describes the peer comparison as the minimum viable valuation context for a target profile. When peer multiples are unavailable from the tools, Claude is told to show the company's own multiples and list selected peer names below the table for the reader's reference.